**Getting a file's Purview classification alongside chat data**

When reading chat messages or file metadata through the Compliance API, you can also receive the sensitivity classification attached to files in chats. For uploads to projects, and for chat uploads too, the Activity Feed displays it. Claude Enterprise organizations received this in beta on December 9, 2026, under the name Microsoft Purview sensitivity labels, or MIP labels.